**The terminal's redirect URI for Claude Code**

The terminal's redirect URI is an address that an admin registers at the organization's identity provider so that developers can sign in from Claude Code. It is needed when developers sign in through the identity provider to a gateway or an Amazon Bedrock proxy, or when they use in-app Workforce Identity sign-in, as set on the Enterprise Admin Console's **Connection** page. The admin adds it to the application already registered for the same sign-in in Claude Desktop. The Claude Desktop URI doesn't work for the terminal, so both URIs stay registered.